**Q: Batch mode for Claude is text-in, text-out only, right? I figured half price meant a stripped-down API.**

That's a misconception. Requests in the Message Batches API can use most Messages API features, including vision, tools and caching. The list of things a batch request can't use is short:

- `stream`
- `speed`
- `fallbacks`
- `max_tokens: 0`
- async tools, meaning the wait tool or a `status` on a `tool_result`

If you work in the Anthropic Java SDK, don't let autocomplete decide for you. The four settings above are not allowed in a batch request even where the builder has a method for them. Check your requests against this list when moving them from live calls into a batch.